A backend developer has grown tired of hearing about style problems and rule violations only after a pull request is opened, days after the code was written. She wants those checks to reach her while she is still working with her coding agent.

Qodo, a plugin listed in the Claude plugin marketplace, addresses this. It brings three things from Qodo into a coding agent: codebase intelligence, coding standards, and code review. Its listing says it brings shift-left code review directly into the Claude Code workflow, meaning that review concerns move earlier in development. In practice the plugin offers two skills. With qodo-get-rules she loads relevant coding rules before writing, and with qodo-pr-resolver she works through Qodo's review comments on her pull request from inside the session.